**Q: I maintain an open-source project that gets pull requests from people I've never met. A colleague told me I shouldn't let the claude-code-security-review action run automatically on those. Is that right?**

Your colleague is right. The README for the claude-code-security-review GitHub Action states that it "is not hardened against prompt injection attacks and should only be used to review trusted PRs." A pull request from an unknown contributor doesn't meet that condition until someone has looked at it.

The README recommends configuring your repository's GitHub Actions settings to use the "Require approval for all external contributors" option. With that option on, workflows run only after a maintainer has reviewed the PR, so the security review action doesn't start on an outside contribution that nobody has checked.